**Restart prompts that remain for otherwise live bootstrap changes**

In Claude Desktop 20.24353.0 or later, a restart still matters for normally restart-free edits from the organization's bootstrap server (its configuration endpoint) in three cases: the response also alters a restart-requiring setting, local MCP servers or extensions are disabled while a Code session is running work, or `sshHostAllowlist` is emptied or removed. Outside those cases, the live group covers many managed MCP server changes, the local Microsoft 365 connector's sensitivity labels, other `sshHostAllowlist` edits, and the keys `defaultModel`, `organizationInstructions`, `disabledBuiltinTools`, `isDesktopExtensionEnabled`, `isDesktopExtensionSignatureRequired`, and `isLocalDevMcpEnabled`.